Hana maintains a live trading dashboard and uses Claude Code's Monitor tool to watch a WebSocket feed. Her team lead has added a permission rule requiring a prompt for every Bash command. After an update, starting the watch prompts her even though she had allowed Monitor, and she wants to know why.

Claude Code 2.1.319 changed Monitor's WebSocket watch to follow a rule that covers every Bash command. The result depends on the type of rule:

- A deny rule on every Bash command refuses the watch.
- Under an ask rule on every Bash command, the prompt appears. An allow on Monitor, bypass mode or auto mode no longer skips it.

Hana's team has the ask rule, so she approves the watch at the prompt. Had the lead written a deny rule instead, the watch would be refused.